One tool on Ingrid's project-tracking server needs two permissions. Her refusals name only the first missing one, so a client learns about the second only after being refused again. She has also copied `offline_access` into her permission list from another app.

Her server is an OAuth-protected MCP server over HTTP, and these refusals are its challenges: the `401` and `403` responses that tell a client what it needs. They should be complete. Where her SDK allows it, Ingrid includes both `resource_metadata` and `scope` in `401` and `403` challenges, and she lists every scope the operation needs at once.

The `offline_access` entry should go. It belongs neither in challenges nor in `scopes_supported` of the server's Protected Resource Metadata, because the MCP server doesn't need refresh tokens.